Claude Tag sessions can normally publish an artifact, which is a web page hosted on claude.ai with its link posted in the thread. If Claude isn't publishing one in a particular Slack channel, check who is in the channel and how it's configured. Claude holds back from publishing artifacts for as long as a Slack guest is present in a channel whose setting is **Channel only**.